# Decision guide: Fable or Mythos, and which version, with the advisor tool

The Claude advisor tool (`advisor_20260301`) is in beta on the Claude API, Claude Platform on AWS and Claude Models on Google Cloud (Anthropic managed). It pairs an executor, which runs the task, with an advisor, which the executor consults for a plan or course correction. For Claude Fable and Claude Mythos models, the version number settles compatibility and the name does not.

**Replacing Fable with Mythos, or the reverse?** At the same version (5, 5.1 or 5.2), the pair stays valid. Both models accept the same advisors, both advise the same executors, and each can advise the other.

**Running Fable 5.2 or Mythos 5.2 as executor?** These models target demanding reasoning and long-horizon agentic work. Set the advisor to `claude-fable-5-2` or `claude-mythos-5-2`, the only two they accept.

**Running Fable 5.1 or Mythos 5.1?** Pick a Fable or Mythos advisor at the same version or later: `claude-fable-5-1`, `claude-mythos-5-1` or either 5.2 model. A version 5 advisor is too early.

**Wanting an Opus advisor?** Among Fable and Mythos executors, only version 5 allows it. Fable 5 and Mythos 5 take `claude-opus-5-6`, `claude-opus-5-5` and `claude-opus-5`, alongside all six Fable and Mythos models at 5.2, 5.1 and 5.

```json
{
  "model": "claude-mythos-5",
  "tools": [
    {"type": "advisor_20260301", "name": "advisor", "model": "claude-opus-5-5"}
  ]
}
```

Changing that executor to `claude-fable-5` keeps the request valid. Changing it to `claude-mythos-5-1` makes it fail with a `400 invalid_request_error`.

**Considering Opus 5.6 as the advisor?** It is meant for long-running agentic coding and knowledge work. As a Covered Model it requires 30-day data retention in the advisor role too, unless the organization qualifies for zero data retention with it.